Application Default Credentials are the shared ingredient when the Anthropic Java SDK configures either Google Cloud backend from the environment. The remaining variables tell the two apart. An environment with `ANTHROPIC_GOOGLE_CLOUD_WORKSPACE_ID` and `ANTHROPIC_GOOGLE_CLOUD_PROJECT` suits Claude Models on Google Cloud (Anthropic managed) and the beta `GoogleCloudBackend.fromEnv()`. One with `CLOUD_ML_REGION` and `ANTHROPIC_VERTEX_PROJECT_ID` suits the Google managed offering and `VertexBackend.fromEnv()`. Both classes also provide `builder()`.

```java
// reads ANTHROPIC_GOOGLE_CLOUD_WORKSPACE_ID and ANTHROPIC_GOOGLE_CLOUD_PROJECT
AnthropicClient client = AnthropicOkHttpClient.builder()
    .backend(GoogleCloudBackend.fromEnv())
    .build();
```